Hannah, an analyst at a marketplace for handmade goods, has room for only a few charts on the dashboard that tracks the seller assistant across releases. She asks which numbers deserve the space. The commerce-prompt-caching skill in Anthropic's commerce-builder plugin names four counters worth charting per config version: cache reads as a share of input, `elapsed_ms`, rounds per turn, and blocked `tool_result` events by gate. In the `anthropics/commerce-agents` reference agents, the `turn_complete` event carries the summed `usage` for the turn and its `elapsed_ms`, and `log_model_call` writes one line per model call with the same counters and that call's own time. Hannah builds one chart for each of the four counters and splits every chart by config version.